A radio station's playlist-notes system is half Ruby and half shell scripts that call the Claude API with cURL. Gideon wants to add function calling and hosted agents, and he wonders how much help Claude can give on each half.

The `claude-api` skill, an open-source Agent Skill bundled with Claude Code, covers eight languages. Seven are SDK languages: Python, TypeScript, C#, Go, Java, PHP and Ruby. Each of these has coverage for the Messages API SDK, the tool runner (beta) and Claude Managed Agents (beta), Anthropic's hosted surface for stateful agents.

cURL is the eighth and differs in one respect. It has the Messages API and Managed Agents (beta), but the tool runner doesn't apply to it. If Gideon wants the beta tool runner, that work belongs in the Ruby half.